Some agent ecosystems use a repo-level discovery file. For them, the Zoom plugin at `partner-built/zoom-plugin` supplies `AGENTS.md`, even though its primary packaging is as a Claude plugin. The part that the plugin's README identifies as the reusable core is the `skills/` tree and its `SKILL.md` files. As for licensing, the terms that cover the Zoom plugin are those of MIT.